**The same request code copied into every tool**

Olga teaches an evening programming class. Her students' Model Context Protocol (MCP) weather servers repeat headers, timeouts and `try` blocks in each tool, slightly differently each time. She wants one shared function to show them.

The MCP weather server tutorial for the Python MCP SDK (2.4.0 or higher, Python 3.11 or higher) has one: `make_nws_request(url)`. It opens an `httpx2.AsyncClient`, sends a `User-Agent` header and `Accept: application/geo+json` to the National Weather Service API with `timeout=30.0`, calls `raise_for_status()` and returns the parsed JSON. On any exception it returns `None`, so each calling tool has to check for that. Her students install nothing extra, because `httpx2` is the HTTP client that the SDK depends on and arrives with `mcp`.

```python
from typing import Any

import httpx2

USER_AGENT = "weather-app/1.0"

async def make_nws_request(url: str) -> dict[str, Any] | None:
    """Make a request to the NWS API with proper error handling."""
    headers = {"User-Agent": USER_AGENT, "Accept": "application/geo+json"}
    async with httpx2.AsyncClient() as client:
        try:
            response = await client.get(url, headers=headers, timeout=30.0)
            response.raise_for_status()
            return response.json()
        except Exception:
            return None
```